# Code review: the Modal deploy script for a Claude Agent SDK agent

The code under review is the core of `hosting/modal/modal_app.py` from the Claude Cookbook recipe "Hosting your agent". It puts a containerized Python Claude Agent SDK research agent on Modal.

```python
app = modal.App.lookup("research-agent-hosting", create_if_missing=True)
image = modal.Image.from_dockerfile("hosting/Dockerfile", context_dir=".")
auth_token = secrets.token_urlsafe(32)
sandbox = modal.Sandbox.create(
    "serve",
    app=app,
    image=image,
    secrets=[
        modal.Secret.from_name("anthropic"),
        modal.Secret.from_dict({"AGENT_AUTH_TOKEN": auth_token}),
    ],
    volumes={"/data": sessions_volume},
    encrypted_ports=[8000],
)
print(sandbox.tunnels()[8000].url)
```

**Image.** The script builds from the Dockerfile that the recipe's Docker tier already uses, and it stays short because nothing about the agent changes. Running that image through `modal.Sandbox` yields a public HTTPS URL, scale-to-zero and no servers to look after.

**`"serve"`.** Modal appends this first argument to the image's ENTRYPOINT, which is the role `command:` plays in Docker Compose.

**`auth_token`.** Keep this line. Whoever holds an unprotected URL can spend your Anthropic API budget. The recipe's Docker and Kubernetes tiers assume an authenticating gateway in front of the agent, but the Modal tier has none, so each deploy generates its own bearer token and hands it to the container as `AGENT_AUTH_TOKEN`. Nothing else guards the URL, so avoid sharing the URL and the token together.

**`volumes`.** `sessions_volume` is a `modal.Volume` mounted at `/data`, where sessions (the conversations the SDK writes to disk for later resumption) are kept with the same `CLAUDE_CONFIG_DIR` trick as the Docker tier. One caveat applies: when many sandboxes write concurrently and Volume commit semantics cause trouble, swap in a SessionStore, an adapter that mirrors transcripts to shared storage. The Kubernetes tier and production deployments use a SessionStore too.

**Last line.** The printed value is the tunnel URL for port 8000.